Reading usage logs for a garden-supply agent, Wen sees that the final round of one long, tool-heavy turn read less from cache than the rounds before it and suspects a bug. In the reference agents of Anthropic's `anthropics/commerce-agents` repository this is expected. The capped last round runs with `tool_choice: none`, and `tool_choice` keys the messages span, the cached part of the request holding the conversation. That round misses the messages span only; the system and tool spans still hit. The turn loops also skip the rolling marker, the breakpoint on the newest persisted message, on that round, because an entry written under `none` is one that no `auto` round reads. The commerce-prompt-caching skill places this logic in `build_request_messages` and the loops' `rolling_breakpoint=` argument. Wen needs no fix.